With the `read:plugins` scope on an Enterprise Admin API key, `GET /v1/organizations/plugins` returns a Claude Enterprise organization's plugins. This Plugins API listing spans the organization's marketplaces and members' personal marketplaces, sorted by `created_at` descending. The Anthropic Python SDK exposes it as an iterable that requests more pages as the loop needs them:

```python
client = anthropic.Anthropic()

plugins = client.organization.plugins.list(owner_type="organization", limit=20)

for plugin in plugins:
    print(f"{plugin.id}: {plugin.name}")
```

In this example, `owner_type="organization"` narrows the result to plugins the organization owns.